Wen, a data engineer, is designing a warehouse table that records staff requests for higher Claude spending caps. She needs column names before loading anything and would rather not guess the JSON layout.

The Claude API's Get Spend Limit Increase Request endpoint, `GET /v1/organizations/spend_limit_increase_requests/{spend_limit_increase_request_id}`, returns a `SpendLimitIncreaseRequest` object. Its example 200 response has ten top-level fields: `id`, `actor`, `created_at`, `period`, `resolution`, `resolved_at`, `resolved_by`, `spend_summary`, `status` and `type`. The `type` field there is set to `"spend_limit_increase_request"`.

Four of those fields are nested objects in the example: `actor`, `resolution`, `resolved_by` and `spend_summary`. The other six are strings. Wen gives the six string fields ordinary columns and stores the four objects as JSON. Her list comes from an example response, so she treats it as a starting layout.